`external_key_provider_mismatch` is a Claude API beta error code with HTTP status 400. It means the External Key is held by a key management service that the endpoint being called does not take. Two things are named in the message: the field, and the service that the endpoint does take. Its details object is `BetaExternalKeyProviderMismatchErrorDetails`:

```json
{"error_code": "external_key_provider_mismatch"}
```